Assigning a task and setting a memory store permission both require different client code after self-hosted Claude Managed Agents leaves 0.16.0 behind. A task now travels as a `user.message`, because outcomes are gone and `user.define_outcome` is answered with a `400` error. Any outcome still open at upgrade time never receives a verdict, so wait for it to finish. A permission is now best written as the string `read_only` or `read_write`, since the numbers for `access` silently mean the reverse of what they did.